**Q: So Zoom MCP is basically the replacement for the Zoom APIs now, right? I figured I should pick one and move on.**

No. The "APIs vs MCP Routing" guide in the partner-built Zoom plugin for Claude, found in Anthropic's `knowledge-work-plugins` repository, calls the two complementary. According to that guide, Zoom APIs are best for deterministic system integrations, and Zoom MCP is best for AI-driven tool-based workflows, where an agent picks tools based on context.

Some systems should not pick just one. For enterprise AI systems that need both a stable automation core and an adaptive AI layer, the guide advises using Zoom APIs and Zoom MCP together.